**Why a delivered secret helper waits for user approval**

No approval step applies when Claude Desktop on 3P (third-party) gets its OAuth client secret script setting from the Enterprise Admin Console, an MDM profile or the local configuration file. Delivery from a bootstrap server (a server that returns configuration) is different: the user must approve the value first, unless machine-scoped device management supplied that server's address. Administrators can override this default with `trustBootstrapDelivery`. The setting in question is `oauth.clientSecretHelper` in `managedMcpServers`.